**Our Claude Tag Bundle lists `acme-labs/*`. That just means the repos that existed when someone added it, right?**

It isn't a snapshot. In a Bundle's repository lists, an `owner/*` entry covers all the repositories that Claude's GitHub App reaches in that GitHub organization, and it extends to repositories that the App reaches later. If the App's installation comes to reach another `acme-labs` repository next month, `acme-labs/*` covers it with no change to the Bundle.

An entry like `acme/api` is different because it names exactly one repository. Both forms can share a list in the Claude Tag API (beta, Claude Enterprise organizations only):

```json
{
  "repositories": ["acme-labs/*", "acme/api"]
}
```